An automated test for a petition-signing website asserts that logging out returns at least one entry in `revoked_connection_ids`. The list keeps coming back empty, and the developer suspects that revocation is broken.

The site identifies visitors through signing in with Claude, a Beta Service that can change, and requests only `openid` and `email`. A sign-in connection, the link between a person and an app, is made only when the sign-in includes the `offline_access` scope. This site's sign-ins leave it out, so no connection exists to be listed.

For such a sign-in, sending the access token as `token` in a revocation request ends that one token and nothing else, and `revoked_connection_ids` in the response is empty. The test should expect the empty list.